Claude Duet, Anthropic's proactive agent, was tested by an external penetration-testing firm that had access to Anthropic's source code. Anthropic's post "Claude Duet safety, privacy, and security," published October 23, 2026 and updated December 10, 2026, said that a follow-on engagement covering the cloud browser and the sign-in form for passwords was running at the time.